"Model deprecations" is the Claude Platform page that lists lifecycle status and retirement commitments. Its scope is every Claude model, so it is not limited to one family or version. The URL is https://platform.claude.com/docs/en/about-claude/model-deprecations. Claude Sonnet 5.5 shows what these two kinds of information look like: its status is Active (legacy), and its retirement is set for no sooner than September 28, 2027.